# Troubleshooting: Claude miscounts objects in a photo

**Applies to:** image requests sent through the Anthropic Python SDK. The case below comes from the Claude Cookbook vision notebook (May 8, 2024), whose code sets the model to `claude-opus-5-5`.

**Symptom.** Claude states a number that does not match the picture. In the notebook's recorded run, a photo of 9 dogs was sent with only the text "How many dogs are in this picture?", and the reply reported 10 dogs.

**Remedy.** The notebook treats this as a hallucination, meaning a statement about something that is not in the image, and fixes it with traditional prompt engineering. One such technique is role assignment: telling Claude what kind of expert it is. Keep the request shape, with the image block followed by a text block in one user message, and rewrite the text:

```python
import base64
from anthropic import Anthropic

client = Anthropic()
MODEL_NAME = "claude-opus-5-5"

with open("nine_dogs.jpg", "rb") as f:
    data = base64.b64encode(f.read()).decode("utf-8")

message_list = [
    {
        "role": "user",
        "content": [
            {"type": "image", "source": {"type": "base64", "media_type": "image/jpeg", "data": data}},
            {
                "type": "text",
                "text": "You have perfect vision and pay great attention to detail which makes you an expert at counting objects in images. How many dogs are in this picture? Before providing the answer in <answer> tags, think step by step in <thinking> tags and analyze every part of the image.",
            },
        ],
    }
]
response = client.messages.create(model=MODEL_NAME, max_tokens=2048, messages=message_list)
```

**What changed.** The new prompt adds a role (a detail-oriented counting expert with perfect vision), a request for step-by-step reasoning over every part of the image inside `<thinking>` tags, and `<answer>` tags for the final result.

**Result.** In the notebook's second run, the reply scanned the photo from left to right, described the dogs as it went, and gave 9 as the answer.